Every change in a maintainer's open-source library arrives as a pull request, and she wants Claude Code to help examine them. Two official add-ons sound similar, and she is unsure which fits.

Both are official Claude Code plugins, meaning installable collections of skills, commands, agents and hooks. The first, pr-review-toolkit, is best for PR review workflows and offers specialized review agents for code, tests and types. The second, code-review, is best for automated code review and performs multi-agent review with confidence scoring.

The claude-automation-recommender skill, part of the claude-code-setup plugin in anthropics/claude-plugins-official, has a quick reference that pairs codebase signals with plugins. For a PR-based workflow like hers, it recommends pr-review-toolkit:

```bash
/plugin install pr-review-toolkit
```

If she wants review with confidence scoring, `/plugin install code-review` installs the other one.